To learn where a target company's growth comes from and how well it holds up against rivals, an investor can put direct questions to management: "What's driving growth? Price vs. volume vs. new customers" and "Who do you lose deals to and why?" Related prompts cover the revenue split by customer, segment and geography, the sales cycle, how win rate has trended, growth opportunities over the next 3-5 years, the defensibility of the moat, and how customers compare the company with alternatives. These form the Revenue & Growth and Competitive Positioning groups of Anthropic's dd-meeting-prep skill.